An IT administrator at a design studio hears two different reports in one week. One employee's installed artifact app began requesting to show notifications, and another's requested control of the whole laptop. He wants to know whether a single switch caused both.

Two separate organization settings are involved, and the Compliance API's activity feed (`GET /v1/compliance/activities`) logs them under different names inside the `updates` array of a `ClaudeOrganizationSettingsUpdated` activity:

- `artifact_app_permissions_enabled` appears when someone changes whether installed artifact apps may ask members for desktop features, notifications and keyboard shortcuts among them.
- `artifact_app_full_access_enabled` appears when someone changes whether those apps may ask members for full access to their computer.

He should search for each type on its own and compare `previous_value` with `current_value`, both optional booleans that can be null. Finding one entry tells him nothing about the other setting.